**For Claude on Google Cloud, the Anthropic managed option, where do my project and workspace go when I upload a file? And what do I use as the token?**

Both identifiers belong in the URL, and gcloud supplies the token. This is the Upload File request for Google Cloud (Anthropic managed):

```bash
curl https://claude.googleapis.com/v1/projects/$ANTHROPIC_GOOGLE_CLOUD_PROJECT/locations/global/workspaces/$ANTHROPIC_GOOGLE_CLOUD_WORKSPACE_ID/invoke/v1/files \
    -H 'Content-Type: multipart/form-data' \
    -H 'anthropic-version: 2026-10-21' \
    -H "Authorization: Bearer $(gcloud auth application-default print-access-token)" \
    -F 'file=@/path/to/file'
```

`ANTHROPIC_GOOGLE_CLOUD_PROJECT` follows `projects/`, the location segment is `global`, and `ANTHROPIC_GOOGLE_CLOUD_WORKSPACE_ID` follows `workspaces/`, with `invoke/v1/files` at the end. The bearer token is the output of `gcloud auth application-default print-access-token`, which the shell inserts into the `Authorization` header. No workspace header appears in this example.